**A 3D file without a drawing**

If a customer supplies both a 3D file and a drawing, the `rfq-to-quote` skill in Claude for Manufacturing treats the drawing as the geometry and uses C2. With only a STEP or similar file, nothing is sketched, extruded or altered. Using Fusion, through an import the skill calls unverified, Claude is to load it into a new document, check integrity before and after, and read bodies, bounding box, volume and faces without writing. The estimator confirms recognised holes, pockets and faces at Gate 3; datums are all `inferred`, as STEP names none. Emitting `origin: customer_step` and `cad_backend: fusion`, this is Path C1.